Last week Marcus ordered filters for his pool service company, and the delivery has not arrived. His records show only what is on the shelf, so a buy list built from them could tell him to order the same filters again. The inventory-planner skill in Anthropic's Small Business plugin needs units on order to prevent double-ordering. When the figure is missing, the skill tells Claude to ask for it, and says of this field: "This one is worth chasing — it causes real over-buying." Marcus's records also lack lead times, the time each vendor takes to deliver, which show whether there is still time to order. The skill asks for a missing lead time once per vendor and remembers the answer.